`/number_management/sms_consent` is the Zoom Number Management API path for SMS consent policies. GET lists policies, POST creates one and DELETE deletes policies. With a `{consentId}` segment added, GET retrieves a single policy and PATCH updates it. The Zoom plugin for Claude pairs each endpoint with its operation ID:

```
GET    /number_management/sms_consent              ListSMSConsents
POST   /number_management/sms_consent              CreateSMSConsent
DELETE /number_management/sms_consent              DeleteSMSConsents
GET    /number_management/sms_consent/{consentId}  GetSMSConsent
PATCH  /number_management/sms_consent/{consentId}  UpdateSMSConsent
```